**Worked example: an app with records and sign-ins on Control Plane**

Suppose a user wants a small app in which club members sign in and record which books they have borrowed. The user works with Claude through Control Plane, a Claude marketplace plugin for deploying containerized apps. The steps below follow what the plugin's listing describes.

*Connecting.* The user connects and grants access to one organization. From then on, the Control Plane connector acts only on that granted organization.

*Planning.* This app keeps records and has sign-ins, so code does not come first. For any app that keeps records, files, or sign-ins, the plugin plans the database, the storage, and the sign-in together with the user, and it does so before writing any code.

*Choosing a database.* The options are PostgreSQL, MySQL, MariaDB, MongoDB, and Redis. In this example the user settles on PostgreSQL, and the plugin adds it.

*Handling a secret.* If the app needs a secret value, the user does not paste it into the conversation. Either Control Plane generates the value, or the user types it into the Control Plane Console. The listing rules out the chat for this.

*Finishing.* The user asks for two more things that the plugin offers, a custom domain for the app and autoscaling.